# Design note: one assistant, two MCP servers

**Goal.** An assistant on `claude-opus-5-6` needs tools from two remote Model Context Protocol (MCP) servers, with dozens of tools between them. It uses the MCP connector, a beta feature of the Claude Messages API that is turned on by one `mcp-client` beta header.

**Request layout.** Both servers go in a single request. Each has a definition in `mcp_servers` and a matching `mcp_toolset` entry in `tools`, linked by name. The relevant fields are:

```json
{
  "mcp_servers": [
    {"type": "url", "url": "https://mcp.example1.com/sse", "name": "mcp-server-1", "authorization_token": "TOKEN1"},
    {"type": "url", "url": "https://mcp.example2.com/sse", "name": "mcp-server-2", "authorization_token": "TOKEN2"}
  ],
  "tools": [
    {"type": "mcp_toolset", "mcp_server_name": "mcp-server-1"},
    {"type": "mcp_toolset", "mcp_server_name": "mcp-server-2", "default_config": {"defer_loading": true}}
  ]
}
```

**Tool selection.** Faced with many tools, `claude-opus-5-6` chooses by tool name and description. We will make descriptions clear and specific, since that improves selection accuracy.

**Tool volume.** At this size, `defer_loading` combined with the Tool search tool is worth considering, because the pair surfaces only the tools relevant to each query. The layout above sets `defer_loading` in the `default_config` of the second server's toolset. The Tool search tool's own entry isn't shown.

**Credentials.** Both servers require OAuth, so each definition carries its own access token in `authorization_token`. Our application finishes the OAuth flow before calling the API and is responsible for refreshing tokens as needed.

**Trust.** If we send `mcp-client-2026-11-21` to receive tool images, those images get to Claude ahead of any check in our code. Text inside an image could be written to steer Claude, which is indirect prompt injection. Only servers we trust will be connected.